**What changed for Managed Agents agent configuration in late July 2026? Short version, please.**

Two things arrived for Claude Managed Agents on July 22, 2026.

First, an agent's model configuration gained an effort level: pass `effort` inside the `model` object when you create the agent.

Second, the `version` field on agent updates became optional, which gives you two update modes:

- **With `version`:** optimistic concurrency. The API compares the version you send with the agent's version, and a mismatch returns a 409 error.
- **Without `version`:** the update is applied unconditionally, with no mismatch check.

Send `version` when someone else might have edited the agent since you read it. Leave it out when your update should go through regardless.